Before renewing its Copilot and Cursor licenses, a sports ticketing company wants to see how they stack up against Claude Code, which half the backend team adopted last quarter. So far the comparison rests on a hallway poll.

AI tool comparison is one of the uses of the Claude Code Analytics API: its metrics can be exported and set beside figures for other AI coding tools, Copilot and Cursor among them. The API supplies the Claude Code column, including `num_sessions`, `lines_of_code.added`, `commits_by_claude_code`, `pull_requests_by_claude_code`, accepted and rejected tool proposals, and `estimated_cost.amount` in US cents.

The export job requests `/v1/organizations/usage_report/claude_code` once per day of the quarter, setting `starting_at` to each date, and follows `next_page` while `has_more` is `true`. It needs Admin API credentials, and it sees only Claude Code usage on the Claude API.